**Finding out who changed or looked at a workspace's members**

Reading a workspace's membership leaves a record in the Claude Compliance API activity feed, just as changing it does. When someone views a single member, the feed records `platform_workspace_member_viewed`; when someone lists the members, it records `platform_workspace_members_listed`. Changes to the roster have their own names: an addition is `platform_workspace_member_added`, a removal is `platform_workspace_member_removed`, and an update to a member is `platform_workspace_member_updated`. Any of the five can be passed in `activity_types[]` when calling `GET /v1/compliance/activities`.

```
GET /v1/compliance/activities?activity_types[]=platform_workspace_member_viewed&activity_types[]=platform_workspace_members_listed
```